# Local and remote session endpoints compared: Compliance API throttling

Claude Platform's Compliance API serves two kinds of session. Local sessions run on users' machines, and remote sessions run in the cloud. Both endpoint families draw on the shared limit of 600 requests per minute for each parent organization, but their 429 responses can mean different things.

| | Local session endpoints | Remote session endpoints |
| --- | --- | --- |
| Request budgets | Shared limit only | Shared limit plus a second budget keyed to the parent organization |
| Extra limit on listing | None | A lower limit for `order_by=updated_at` |
| 429 unrelated to any budget | Possible on the messages endpoint | Never returned |

**Remote sessions.** When the second budget refuses a request, `retry-after` is always `1`. That value is a floor on the wait and does not say when the budget resets. Any `anthropic-ratelimit-*` headers on the response report the shared limit, so they reveal nothing about the budget that ran out. A client that gets the 429 again backs off exponentially.

A list request with `order_by=updated_at` that passes the shared limit is counted against the lower limit for that order as well. Its `anthropic-ratelimit-requests-*` headers show whichever of those two limits refused it, or else the one with fewer requests left.

**Local sessions.** One endpoint, `GET /v1/compliance/apps/sessions/local/{session_id}/messages`, might answer a page of a very large session with "server busy reading large transcripts", under either `order` value. No other endpoint returns it. It arrives as a 429 of type `rate_limit_error`, exactly like throttling, yet it is neither a rate limit nor a limit on the organization. The reliable marker is `transcript_read_server_busy` in `error.details.error_code`; the message wording might change.